**Q:** Does the quiz at the end of the Claude Academy educators' course ask anything about keeping kids' information safe?

**A:** Yes. If you are taking AI Fluency for pK–12 Educators on Claude Academy, one of the topics its final Course Quiz covers is how to protect student data when you use AI tools. Review that material before you start, along with the quiz's other subjects: what AI Fluency means, where generative AI falls short, and how each of the 4Ds looks in everyday classroom and school scenarios. The quiz has 8 questions, and a score of 80% or higher passes.